Months after setup, a plant moves to a new shift pattern, and the scheduler has also found a few more documents. She worries that going through setup again will erase the templates and standards already captured.

The `onboarding` skill of the Claude for Manufacturing plugin treats setup as repeatable, since shift patterns change, connectors come online and sites get added. A re-run touches only what changed. Claude is told to show current against proposed side by side, change only what the user confirms, never overwrite silently and never wipe unrelated configuration.

For the documents, saying "Here's more" re-runs Step 2, the bulk document drop, over the new files only. Claude then goes through the steps that those files route to, presenting each as *confirm or correct*.